An engineer at a customer support company had built her ticket-sorting service on Claude Haiku 4.5 and reached the model through Microsoft Foundry. In mid-December 2025 she wondered whether she could yet require its replies to follow a fixed format, since the November launch had not included her model.

By then she could. Structured outputs is the Claude Developer Platform feature that, per Anthropic, keeps API responses matched to a developer's JSON schemas or tool definitions. It launched on November 14, 2025 in public beta for Claude Sonnet 4.5 and Opus 4.1, with Haiku 4.5 support promised soon. In an update dated December 4, 2025, Anthropic said the feature had become available on Claude Haiku 4.5, supported in two places: natively on the Claude Developer Platform and in Microsoft Foundry. Her model and her route to it were both covered.